**Decision guide: which Claude Platform usage or cost report answers the question?**

Claude Platform has the Usage and Cost Analytics API (beta) and, beside it, several legacy reports. The dates involved decide which one to call.

**History from 2026-01-01 on, within the last 456 days.** Call `GET /v1/organizations/analytics/usage` for token and request counts, or `GET /v1/organizations/analytics/cost` for USD. Both can slice the history by `model`, `workspace_id`, `api_key_id`, `service_tier`, `product` or `actor`.

**Anything older.** The legacy Admin API reports, `GET /v1/organizations/usage_report/messages` and `GET /v1/organizations/cost_report`, have no earliest date. Claude Console organizations can call both. Claude Models on Google Cloud (Anthropic managed) offers the usage report alone, and Claude Platform on AWS offers neither.

**Tokens used today.** Where it is available, call `usage_report/messages` with `bucket_width=1h` or `1m`. It runs about 30 minutes behind and shows a time bucket only once that bucket has ended. With `1d` it reaches no further than the last UTC midnight.

**Dollars spent today.** Only `/v1/organizations/analytics/cost` has them, and only up to the `data_refreshed_at` in its response, which marks the end of complete data. The legacy `cost_report` cannot help, because it is daily and ends at the last UTC midnight. It also omits Priority Tier costs, unlike `usage_report/messages`.

**A Claude Enterprise organization looking at its older reports.** `usage_report`, `cost_report`, `user_usage_report` and `user_cost_report` under `/v1/organizations/analytics/` are legacy as well. They start at the same 2026-01-01 date, look back the same 456 days and carry the same 4-to-24-hour delay as the new endpoints. They add nothing for same-day or pre-2026 questions.